For automations, Claude has five tools available: `automation_create`, `automation_list`, `automation_test`, `automation_update` and `automation_delete`. For conversations, it has three more under a shared prefix: `conversations_search`, `conversations_explorer` and `conversations_data_analysis`. These eight tools are part of the Perspective AI connector, the Claude marketplace listing for running customer research as conversations led by an AI interviewer.